A firm's analysts build a prospect's full proposal from a detailed internal document with three headings. The first, Per-Account Line Items, records account type and custodian, holdings with shares or units, value, cost basis, fees, statement date and restrictions. The second, Data Quality Flags, notes problems such as partial scans or stale dates by account or line item. The third, Inferred vs. Read, treats figures as read off a file unless marked inferred or as from a prior conversation. This document is the Analyst Handoff from prospect-intake, a skill in Anthropic's Claude for Financial Advisors plugin.